Hannah manages three products for a company that makes clinic scheduling software. On a typical morning she switches between her AI assistant and her planning tool a dozen times to check pending work, write requirements and decide what comes first. She would like to stay in one place.

Her planning tool is Craft.io, a product management platform, and it offers an MCP (Model Context Protocol) server for Claude. According to the Craft.io listing in the Claude marketplace, this server lets Claude query and manage backlog items, draft PRDs (product requirements documents) grounded in real customer evidence, and prioritize work across workspaces and portfolios, "all without leaving your AI workflow." The listing says Claude works with full awareness of the product context through the server. Those three abilities correspond to Hannah's three reasons for switching windows: checking work, writing requirements and setting order.